**Q: What happens in the write stage of Harness Loop?**

The write stage is stage 3 of Harness Loop by Thinh Le, a Claude marketplace plugin with a five-stage process for AI coding agents, and its skill is harness-write. You use it when implementing slices from a technical design that has been settled, so it follows the stage 2 skill, harness-tech-design.

The skill builds against the recorded contracts, with one builder per area working in parallel. It also records the as-built contract. After harness-write, the loop continues with harness-review at stage 4 and harness-verify at stage 5, and verification is also used per slice as slices land.